Mark Richards, CEO of the construction and mining safety company Presien, described how his company uses Claude in Anthropic's case study. After noting what led Presien to Claude, he said the model was adopted "Not as a chatbot layer sitting on top of our data, but as the reasoning engine at the heart of our intelligence platform."